**The Plugin object returned by Create Plugin**

Create Plugin (`POST /v1/organizations/plugins`) in the Plugins API answers a successful request with HTTP 200 and a Plugin object marked `"type": "plugin"`. Its fields are `id`, `components`, `content_scan`, `created_at`, `created_by`, `description`, `display_name`, `latest_version_id`, `manifest_version`, `marketplace_id`, `name`, `organization_installation_preference`, `organization_installation_preference_inherited`, `owner`, `reach`, `served_version_id`, `served_version_pinned`, `type` and `updated_at`. The Plugins API is available to Claude Enterprise organizations only. It is not available to Claude Platform (Claude Console) organizations or to organizations with HIPAA readiness enabled.